A developer building a recipe-planning assistant wants Claude to look things up on the web, keep notes between turns, and call her own pantry database. She has been wondering whether each of these needs its own request format.

On the Claude API, all three go in one `tools` array. Anthropic supplies two kinds of tools. Server tools, such as web search, run on Anthropic's infrastructure. Client tools, such as memory, have a schema that Anthropic defines, while her application carries out the execution. Her pantry lookup is a user-defined tool, and it sits in the same array next to both kinds.

The split tells her where the work happens. She writes no execution code for web search (`web_search_20260318`), but she must handle calls to the memory tool (`memory_20250818`) and to her pantry tool in her own application.